Auto-disable is the mechanism that turns off a Managed Agents webhook endpoint automatically. It has three triggers: a `3xx` response, a URL that resolves to a non-public IP, and continuous delivery failure over a sustained period. Each trigger sets `disabled_reason` on the endpoint. All three are reversible from the Console, but events emitted while the endpoint was disabled are not replayed once it is enabled again.